While writing a parser for every event type in the beta Managed Agents events API on Amazon Bedrock, Tomasz reaches the event that defines a graded goal. He wonders who creates its identifier and what its timestamp measures.

That event is `user.define_outcome`. The server generates its `outcome_id`, an ID that starts with `outc_`. The `span.outcome_evaluation_*` events (`start`, `ongoing` and `end`) refer to the outcome by this ID, and so does the session's `outcome_evaluations` list. The `processed_at` field changes meaning over time: it holds the arrival time while the outcome waits, and afterwards the time the server processed the event.

Tomasz cannot produce a sample by sending the event himself. Outcomes are unsupported on Amazon Bedrock, which rejects a request that sends `user.define_outcome` with a 400 error.